Reading a plugin's practice-profile template in the claude-for-legal repository, Oren followed a mention of some shared templates and could not find them in the plugin's folder. He found them one level up and considered relocating them so the mention would resolve.

What he found is the `references/` directory, which holds shared templates (company-profile, dashboard). It lives only at the repo root and is not shipped inside any plugin directory. Several plugin `CLAUDE.md` templates nevertheless refer to it as if it were inside the plugin.

The repository's top-level CLAUDE.md, which guides work on the repo, already records this mismatch under "Things to leave alone." It calls it "a known gap, not a thing to silently move." Oren has therefore run into a recognized issue, and he should not quietly move `references/` into a plugin as part of his change.